To learn which host a Claude Managed Agents (beta) cloud sandbox was denied, read the 403 response: for requests on port 80 or 443 refused over a disallowed host, it states the host. In the strictest setup no host is allowed, though the agent keeps the GitHub repositories, memory stores and files attached to its session. That setup is `limited` networking with no other fields set.